`CLAUDE_CODE_AUTO_MODE_SERVER` set to `0` does not stop provider reviews in Claude Desktop on 3P with Amazon Bedrock after Claude Code's built-in safety check ends on February 16, 2027. From then on, sessions ask the provider for the Auto mode review even with that value. An organization that relies on the variable to stop Code sessions from sending session details to the provider should turn off **Allow Auto mode** (`autoModeEnabled`) before the check ends.